**Q: My understanding is that a new Claude Tag connector stays off until I enable it channel by channel. So I can save PagerDuty now and scope it later?**

That understanding is mistaken for a first credential. In Claude Tag, the first credential you add for a service such as PagerDuty from the **Claude's connectors** tab is switched on in every workspace and every channel as soon as you save it.

If PagerDuty should have narrower reach, review where a new connector applies before you click **Connect**, not afterward. This matters most with a read-write PagerDuty key, which lets Claude acknowledge and resolve incidents and should be on only in a private incident channel.